# Runbook: moving a usage collector from an Admin API key to short-lived tokens

**Applies to:** services in a Claude Console organization that call the beta Usage and Cost Analytics API.

**Does not apply to:** Claude Platform on AWS or Claude Models on Google Cloud (Anthropic managed). Requests there authenticate with the platform's own credentials, not with Console Admin API credentials or Enterprise `read:analytics` keys.

**Purpose.** A Workload Identity Federation rule with the `org:admin` scope gives the service short-lived tokens in place of an Admin API key. After the change, the service holds no long-lived key that could leak.

1. **Set up the rule.** Create the Workload Identity Federation rule and give it the `org:admin` scope.

2. **Update SDK and `ant` CLI callers.** An access token goes in `ANTHROPIC_AUTH_TOKEN`, and the key variable has to be removed:

   ```bash
   export ANTHROPIC_AUTH_TOKEN="<token>"
   unset ANTHROPIC_API_KEY
   ```

   The `unset` line is required. When both variables are present, the SDK and the CLI use the key and ignore the token, so the service would still be running on the old credential.

3. **Update direct HTTP callers.** Swap the credential header and leave the other two in place:

   ```http
   GET /v1/organizations/analytics/cost
   anthropic-beta: analytics-usage-cost-2026-08-24
   anthropic-version: <version>
   authorization: Bearer <token>
   ```

   The `authorization` header replaces `x-api-key`. Raw requests need `anthropic-beta` and `anthropic-version` every time, whereas the SDK and the CLI add those two on their own.

4. **Inspect the deployed environment.** Confirm that nothing injects `ANTHROPIC_API_KEY` back into the process.

**Rollback.** Set `ANTHROPIC_API_KEY` to the service's Admin API key for SDK and CLI callers, and send that key in `x-api-key` for direct HTTP callers.